**Can someone give me a curl command for listing the service accounts in a Claude API workspace?**

This calls the beta List Service Account Workspace Members endpoint:

```bash
curl https://api.anthropic.com/v1/organizations/workspaces/$WORKSPACE_ID/service_accounts \
    -H 'anthropic-version: 2026-10-21' \
    -H "Authorization: Bearer $ANTHROPIC_API_KEY"
```

Set `WORKSPACE_ID` to the ID of the workspace. Despite its name, the `ANTHROPIC_API_KEY` variable must hold an OAuth access token with the `org:admin` scope, obtained from `ant auth login --scope org:admin` or a workload identity federation rule. An Admin API key is not accepted here. If the workspace is archived, the request returns 400.